**Forgot to cap a scheduled Managed Agents job?**

A deployment created without a spending limit can receive one afterwards, and a limit that was cleared can be put back. This sets deployments apart from individual sessions in Claude Managed Agents (beta header `managed-agents-2026-04-01`), where a cap can be changed or removed by update but never added. The deployment's limit is copied onto every session it fires. The field is `budget`, a hard cap on list-priced spend whose `amount` is an integer string in cents, so `"500"` with `currency` `USD` means $5.